**With several pods running under `cma-sandboxes`, do I have to route a follow-up message to the right one myself? And what if that pod is gone?**

You don't route anything. The `cma-sandboxes` Helm chart for Claude Managed Agents (beta) provides session affinity, meaning that each message in a session is delivered to that session's sandbox. A pod does stop once its session has been idle long enough (30 minutes by default), but the session's `/workspace` volume outlives the pod and is kept until the session ends. Suppose the agent wrote a report to `/workspace` in the morning and the pod stopped afterward. The afternoon's message starts a pod on that same volume, with the report still on it.